**Q: Checklist, please: what goes into a report to Anthropic about an MCP tunnel (Claude Enterprise) that stays broken after troubleshooting?**

Send your Anthropic account team four things:

1. The tunnel's ID and its domain.
2. The time of the failure.
3. The output of the tunnel client's `doctor` command, which runs diagnostic checks.
4. The log lines, after you've reviewed them, because logs can hold sensitive data.

On a Helm install named `mcp-tunnel`, run `doctor` like this, replacing `<pod>` with a pod name:

```bash
kubectl -n mcp-tunnel exec <pod> -c tunnel-client -- \
  /tunnel-client doctor --config /etc/tunnel-client/config/tunnel-client-config.yaml
```

If your install uses another name, put it in place of `mcp-tunnel`. For a research preview tunnel, these instructions apply only on release 3.0.0 or later.